**Q: `tau2 run` dies with `ModuleNotFoundError: No module named 'audioop'`. Python 3.13. Fix?**

Install the backport:

```bash
pip install audioop-lts
```

Python 3.13 removed `audioop` from the standard library, and tau2-bench, Sierra's open-source benchmark for agentic tool use, still imports it. The τ-bench setup guide (`TAU_BENCH_SETUP.md`) in Anthropic's "Picking the Right Model" workshop materials says that on 3.13 every `tau2 run` crashes with that exact error until `audioop-lts` is installed. Run the command after `pip install -e .`, in the same virtualenv. Python 3.12 does not need the backport, and the guide prefers 3.12 when it is available.